**Forum thread: "Do I have to add code execution for web search filtering?"**

**Original post.** My Claude API app uses `web_search_20260209`. I read that dynamic filtering depends on code execution. Should I add `code_execution_20250825` to my tools, and will my bill go up?

**Accepted reply.** For filtering alone, add nothing. Dynamic filtering is the step where Claude sifts search or fetch results inside the code execution environment, so the filtering happens before results enter the context window. When it runs, the API sets up the code execution it needs for that request automatically.

The version you named would also be the wrong one. `web_search_20260209`, `web_fetch_20260209` and later releases of those tools need `code_execution_20260120` or newer as their code execution version.

As for the bill, having one of those web tools in the request means you pay standard token costs and nothing extra for code execution in that request. That applies to the filtering and to any code Claude runs directly. Requests that leave the web tools out are charged standard code execution pricing.

**Follow-up from the poster.** Later I want sandbox code to call my own tools. Does that change things?

**Reply.** That feature is programmatic tool calling, and it starts at `code_execution_20260120`, as does REPL state persistence. Watch your model choice: Claude Haiku 4.5 accepts `code_execution_20260120` and `code_execution_20260521`, but it offers neither feature, and those versions act like `code_execution_20250825` on it.